**Questions behind a fair-use assessment**

Four questions frame a fair-use assessment in US copyright law. Is the use transformative, and is it commercial? Is the copied work factual or functional, or is it creative? How much was taken, and how substantial was that portion? What is the effect on the market for the original? The answers are weighed together as a whole. These are the factors of 17 U.S.C. § 107, which the copyright mode of `/ip-legal:infringement-triage` in Anthropic's claude-for-legal repository has Claude walk through without concluding.